**Q: I keep seeing the word "agent" in Anthropic's financial-services repo. What is one actually made of, and where do I find its files?**

In the GitHub repository anthropics/financial-services (Claude for Financial Services), an agent is a self-contained plugin that owns one workflow end to end. It has two ingredients: a system prompt and the skills it uses. Skills are the domain methods and conventions that Claude draws on when they are relevant.

Each agent has its own directory, named by its slug:

```
plugins/agent-plugins/<slug>/
```

The Pitch Agent, for instance, sits in `plugins/agent-plugins/pitch-agent/`. Both ways of running an agent point at that one directory. Claude Cowork references it, and so does the Managed Agent wrapper used for headless deployment, which means the same prompt and skills serve both.